A data engineer at an energy utility has a token script that needs to be told which environment to use. Her first idea is to hand it the environment and the API password together on its command line.

Claude Desktop on 3P supports the first half. In a `managedMcpServers` entry (one MCP server in the managed configuration), `headersHelperArgs` is a string array passed in order to the headers helper script, one argument per entry. Left unset, the script runs with none.

```json
"headersHelper": "/opt/grid/headers.sh",
"headersHelperArgs": ["--env", "production"]
```

An argument cannot be empty or contain a double quote, a percent sign or a control character. The password must stay out, because arguments are visible in the app log and to other processes on the device. By default, values delivered by a bootstrap server apply only after the user approves them, unless machine-scoped device management set that server's address.